A market research librarian pulled a figure from a paid database that has no public web address, and she also has one paper that her report cites over and over. Linking inline suits neither case.

The asset-comps writing style guide in Anthropic's anthropics/life-sciences repository prefers inline links but allows numbered reference lists ([1], [2]) in four cases only:

- The same document is cited 5 or more times; it is defined once and referenced by number.
- Multiple documents support a single claim.
- The URL is over 150 characters and would break reading flow.
- The citation is a licensed database record with no public URL.

For the licensed record, the Sources list gives the database name, record ID and access date, and the text says that the figure is licensed data.